An update that changes only the protocol of an organization's Cowork OpenTelemetry export produces a Claude Compliance API record with no values for the endpoint, resource attributes or content capture, even if those settings are configured. An unset setting is also reported as null, so a null alone cannot tell the two cases apart. This rule applies to every `previous_otlp_*` and `new_otlp_*` field in the `org_cowork_otlp_settings_updated` activity.